**Target URLs for Claude file transfers must answer directly**

A target URL is the address where Claude sends or gets one file for a connector that uses the experimental MCP extension `io.modelcontextprotocol/files`. The storage has to answer at that exact URL, because a redirect fails the transfer. Nothing may stand in front of the URL either: no sign-in page, no bot challenge, and no filter on `User-Agent` or on the address that the request comes from. The requirement holds for upload targets, where Claude sends a user's file, and for download targets, where Claude gets a file that a tool returns.